**Checklist: moving a Claude agent to a cloud platform**

Use this list when an agent on a model with preserved thinking, such as Claude Sonnet 5.5, moves from the Claude API to a cloud provider. Preserved thinking rejects or drops a `thinking` block when the system prompt, tools or messages before it have changed.

- [ ] **Expect the check to follow you.** Amazon Bedrock, Claude Platform on AWS, Google Cloud and Microsoft Foundry all run it.
- [ ] **Confirm each beta separately.** A platform that offers a related beta uses the same header name, but every beta's page lists its own platforms. Do not assume the controls exist at the destination.
- [ ] **Capture responses.** The API response is the only place where the check's result is visible. The diagnosis header, which names the first failing block's cause, is forwarded on a 200 only if the platform chooses to.
- [ ] **Prepare for missing controls.** Where they are not offered, the opt-in `drop_block` test does not apply. Recover from a 400 caused by the check by stripping the thinking and retrying, and both record and persist that strip.
- [ ] **Revisit tools whose text changes.** If the destination offers `inline-tools-2026-09-15`, send a changed same-name definition by value. If that beta is unavailable, freeze every tool's text for the life of the conversation and replay the frozen copy. The description may be stale, but the thinking stays valid.